"Smart Reports delegates" is the name of both a group and a custom role that smart reports creates in a Claude Enterprise organization the first time a delegate is saved. The role is assigned to the group and carries the "Smart Reports delegated admin" permission. Each person added as a delegate is placed in the group, and that membership gives them permission to run reports. Editing these roles manually is not recommended.